**Q: I'd like to tidy up how Claude's replies look in my app, but I don't want to alter the conversation record. Does the Agent SDK have something for display-only changes?**

The `MessageDisplay` hook in the TypeScript Claude Agent SDK is made for that. Hooks are callbacks that run on agent events, and this one fires when an assistant message containing text completes. With it you can reformat the displayed text while the transcript stays unchanged.

Timing matters for how you write the callback: `MessageDisplay` runs once per message and receives the full message text, so you work with the finished message as a whole. The event is TypeScript-only and isn't available in the Python Agent SDK.